**Q: Long Claude Code session, answers getting worse. How do I see if it's running out of room, and what then?**

Run `/context`, which shows how full the context window is. Context pressure is one of the first things to check when Claude Code's answers slip without an error, because conversation state is usually the cause rather than the model.

If the window is close to capacity, you have two commands to choose from. Use `/compact` when you reach a natural breakpoint in the work, or use `/clear` to start fresh. The `/context` output also shows how many tokens MCP tools are using, so you can see their share of the window.